**Q: We're slowly working through Claude Code auto mode problems behind our gateway. Is there any rush? And can I keep one session open while I tweak settings?**

There is a deadline: February 16, 2027, when Claude Code's own classifier requests end. Those are the requests Claude Code makes itself, including in cases where auto mode's server-side checks don't reach a session. Whatever your debugging turns up should be fixed before that date.

As for the open session, don't reuse it. Each time you change something, restart Claude Code and check again by reading the **Auto mode server** row in `/status` before the first prompt and after Claude replies.